Knowing what to fix in a KiCad design, and where the problem sits, is useful before a circuit board is ordered. One plugin in the Claude marketplace on claude.com describes getting that answer from KiCad's own rule checks: its listing says that Claude runs them and reports the fixes and their locations to the user. The plugin making this claim is PCB Checker for KiCad.